Scanned equipment manuals at a dairy cooperative can be enormous. The developer notices that the biggest ones never show up in his screening server's log, and he suspects dropped requests.

Nothing was dropped. File checks, in beta for Claude Enterprise organizations, send the AI security server a request called a file frame for covered claude.ai uploads, but a file over the organization's size limit gets no file frame. By default Anthropic refuses such a file, so the server has nothing to decide.

The refusal doesn't happen in three cases: in shadow mode, outside the rollout percentage, or under **Allow with no check**. There, an oversized file is neither sent to the server nor refused. He should find out which case applied to the manuals, because an empty log can mean either a default refusal or an upload that went unchecked.